**Do I have to implement every computer use action in my desktop driver, or switch each one on by hand?**

Neither is required. The computer toolset, in beta in the Claude Python and TypeScript SDKs, has 17 tools, and your subclass of `BetaAbstractComputerToolset20260801` can implement a subset of them. Each tool you implement is on by default. Each tool you leave out is sent to the API as disabled.

A driver that defines only `screenshot`, `cursor_position`, `left_click`, `type`, and `key`, for instance, has five tools on and the rest disabled. Keyboard tools carry one extra condition: implementing `type`, `key`, or `hold_key` requires a `confirm` callable, unless `configs` turns those tools off.